A public library's reference chat has been changed so that follow-up questions should upload far less. The developer is about to start an overnight timing run of several hundred conversations against the Claude API.

One short check comes first. The change adds a message thread through the `thread` field, which lets each call after a conversation's first send only its new messages. Having the field in the code doesn't show that the API accepted it, and an SDK helper can drop a thread with no error reaching the application.

The developer should run a two-turn conversation and read the byte size of the second request as sent. A request about the size of the new message indicates that `thread` was accepted. One that carries the whole conversation means the overnight run would not be timing a working thread.